A museum's audio-guide team wrote one Claude model ID into its script-drafting service and has left it untouched since launch. The service calls Claude Models on Google Cloud (Anthropic managed), the Anthropic-run Claude API reached through a Google Cloud project. The maintainer keeps a private spreadsheet of guesses about how long the model will stay available and what might follow it.

A model can't be assumed to last indefinitely. Anthropic regularly retires older Claude models as safer and more capable ones launch. The spreadsheet is unnecessary, though, because Anthropic publishes every API deprecation together with recommended replacements at https://platform.claude.com/docs/en/about-claude/model-deprecations.

The maintainer can look up the service's model on that page. If the model appears as deprecated, the page's recommended replacement is the candidate to try on a few exhibit scripts before changing the ID. Questions about the models themselves go to Anthropic Support.